**Seeing `user_switch_off` on one test laptop and `third_party_switch_off` on another in our Claude Desktop diagnostic reports. Two separate problems?**

They have the same cause and the same fix. Both are reasons on a `not_requested` line among the `cli_api_auto_mode_server_check` entries, and both mean that the `CLAUDE_CODE_AUTO_MODE_SERVER` variable is turning off the provider's review, the check in which the model provider behind your LLM gateway judges Claude's actions in Auto mode. Remove the `CLAUDE_CODE_AUTO_MODE_SERVER` variable from each test device. When you run the test again, use a new Code session in **Auto** mode, because a session writes each kind of line to the log only once.